`incomplete_content` is where a block goes if it was cut off and the turn was not resumed; it is not in `content`. This matters with the Anthropic Ruby SDK's `BetaAutoResumeMiddleware` (beta), which finishes turns that stop early, because the API does not resume every request, for example one with a small `max_tokens`. `parsed_output`, the parsed structured output, only reads `content`. It is therefore `nil` for an answer that is still cut off, unless a complete text block comes just before it. If a request that resumes the turn fails, the call raises its error.